A 402 from the Claude API has no exception class of its own in the Python SDK. The way to handle it, or any other status lacking a dedicated class, is to catch the class covering all error responses and check whether its `status_code` matches. Error events delivered during a stream are caught by that same class, which is `APIStatusError` in the `anthropic` package.